Software from six ecosystems can be installed in a Claude Managed Agents (beta) cloud sandbox ahead of the agent's work: system packages through apt-get (`apt`), Rust (`cargo`), Ruby (`gem`), Go modules (`go`), Node.js (`npm`) and Python (`pip`). Execution follows the alphabet. In the Python mapping below, `npm` therefore runs before `pip` although it is written second:

```python
{"pip": ["pandas", "numpy", "scikit-learn"], "npm": ["express"]}
```

That mapping is the value of the environment's `packages` field, which under `limited` networking requires `allow_package_managers` to be `true`.